business-context-intake is a skill provided by Business Context Skills - Automations.app, a plugin listed in the Claude marketplace. It takes business notes as its starting material and turns them into context records that the listing describes as clear and reusable. The records carry facts, evidence, scope, owner and effective dates.